Cost, token counts, web searches, tool calls and latency show up in a hillclimb `report.html` even when nobody asked for them. They are the renderer's fallback, identified as `cost_usd`, `in_tokens`, `out_tokens`, `web_searches`, `tool_calls` and `latency_s`, and used whenever `state.json` has no `perf_fields`. To choose the runtime fields yourself, supply that array. Each entry is what the hillclimb/v2 schema names a `PerfField`, with a string `id` and optional string `label` and `unit`:

```json
{ "perf_fields": [ { "id": "latency_s", "label": "Latency", "unit": "s" } ] }
```